"Remove the tunnel" is a sequence of four steps for an MCP tunnel in Claude Enterprise, and no step starts until the previous one is finished:

1. An Owner (Owner or Primary Owner) removes each custom connector that points at the tunnel domain, in **Organization settings > Connectors** (claude.ai/admin-settings/connectors).
2. The tunnel stack is stopped on every install.
3. The tunnel is archived.
4. The stored credentials are deleted.

The result is permanent.